**Getting a normal session when `claude` opens agent view**

Suppose running `claude` with no arguments brings up agent view (Claude Code's list of background sessions, in research preview) and you want an ordinary conversation. For a single regular session, pass a prompt on the command line, for example `claude "fix the login test"`. To go back to the old startup behavior for good, enter `/config defaultToAgentsView=false`. That command works from a regular session, and it also works after you attach to a session from agent view. The startup behavior comes from the `defaultToAgentsView` setting being on.